Someone on a Pro, Max, Ultra, or Team plan who wants auto mode to take less from their usage limits can update Claude Code to the latest version. Part of that usage may come from the requests Claude Code itself sends to the auto mode classifier, the model that reviews actions in place of the user. For Enterprise plans, and for accounts running through Amazon Bedrock, Microsoft Foundry, Google Cloud's Agent Platform, Claude Platform on AWS, or the Claude API, those classifier requests are included in token usage.